**Why a block shows a signature but no reasoning**

After sending `thinking: {"type": "adaptive"}` to Claude Opus 5.6 in the Messages API, a developer may find that the first content block looks like this:

```json
{"type": "thinking", "thinking": "", "signature": "..."}
```

Nothing has gone wrong. This is a thinking block under the default setting, which hides the text of the reasoning while still returning the `signature`, an encrypted copy of the full thinking. The answer comes next, in a block of type `text`.